A cache hit that costs $0.01 per million tokens on a shorter prompt costs $0.05 once the prompt exceeds 100,000 tokens. The other rates rise fivefold at the same threshold: base input goes from $0.10 to $0.50, 5-minute cache writes from $0.125 to $0.625, 1-hour cache writes from $0.20 to $1, and output from $0.50 to $2.50. Tokens read from or written to the cache are included in the prompt length. This length-based prompt caching pricing on the Claude API applies to Claude Haiku 5.5.